Priya builds a small Claude Code plugin that shows a live preview of whatever the model is typing into a tool call. At home the text trickles in. On her company machine the pieces arrive blank for a while, and then the whole input lands at once.

This is how Claude Code behaves where the sec-default mod, the security default for organizations, is seated. Her plugin is a mod, meaning its behaviour lives in a hooks module, and it hooks `turn.step`. Where a person's mod hooks `turn.step`, a model call's input pieces reach it together, once sec-default has been told of the call, with empty pieces until then. sec-default is told by a `tool.call` that runs nothing, and it remembers the input so that a person's mod cannot carry out the call before the permission check allows it.